An added host on a Claude Enterprise MCP tunnel uses the certificate authority (CA) of its first host. This matters when an engineer lists the CAs that should be on the tunnel during a compromise check, because the CA expected for an added host is the first host's CA. A proxy on an added host still counts in the later step that looks for an old server certificate that might remain in service.